Tomás, a freelance web developer, uses Claude Code to edit a client's site. He has assumed that the tool only touches source files, so whenever a change is finished he leaves the session, opens another window and handles the repository's history himself.

That split is unnecessary, since Claude Code supports git operations for version control. Tomás can ask Claude Code to take care of the git work for the change in the same session where the edits were made. Git support is one of several ways Claude Code fits into existing development tooling: it also integrates with GitHub Actions for CI/CD and can connect to various platforms through MCP servers. If Tomás wants fewer permission prompts as he works, choosing "Yes, and don't ask again for similar commands" builds up permissions incrementally.